Claude Opus 4.5 has smaller token limits than any model in the current Claude lineup.

| Model | Context window | Max output |
| :---- | :---- | :---- |
| Claude Opus 4.5 (deprecated) | 200K | 64K |
| Claude Fable 5.2, Opus 5.6, Sonnet 5.6, Haiku 5.5 | 1M | 128K |

Its 200K-token window, about 150k words, is a fifth of the current size, and its output limit is half. The max output figures are limits of the synchronous Messages API.